**Q: My impression is that Advolve is basically an ad-creative generator, and people still set up and tune the campaigns themselves. Is that fair?**

That leaves out the company's second stage. Co-founder João Sobreira said in Anthropic's case study that Advolve did start with static creative assets and copywriting, and then went further: "Then, we expanded to automate the entire cross-platform campaign configuration, deployment, and optimization." By his account, Advolve uses machine learning to allocate budgets dynamically across platforms and to adapt content for the best return on ad spend. So Advolve's platform, which has Claude as its central orchestrator, covers campaign setup, launch and tuning as well as the creative.